The email address typed in during account setup for Claude Models on Google Cloud (Anthropic managed) matters again later. If it belongs to a public email provider, no second recipient can be added. Otherwise, one extra address in that same domain is allowed, provided you enter it before you accept. Delivery isn't certain when a workspace uses a customer-managed encryption key; in that case, download the agreement from the **HIPAA compliance** card. The message concerned is the acceptance record for Anthropic's Business Associate Agreement (BAA).